**Q: Are the XML tag names in the Claude Cookbook orchestrator-workers prompts just decoration? I'd like to rename `<response>` to `<copy>`.**

They are functional. Both the orchestrator prompt (for the planning LLM) and the worker prompt (for the LLMs doing subtasks) show the exact XML format to return, so that parsing is reliable. The Python code looks up those same names with the regex helper `extract_xml(text, tag)`:

```python
analysis = extract_xml(orchestrator_response, "analysis")
tasks_xml = extract_xml(orchestrator_response, "tasks")
worker_content = extract_xml(worker_response, "response")
```

The tags `analysis` and `tasks` appear in the orchestrator prompt, and `response` appears in the worker prompt. Renaming is fine as long as you change both places: the tag shown in the prompt and the string passed to `extract_xml`.